**`Update.exe --uninstall -s` for the legacy Claude Desktop install**

`Update.exe --uninstall -s` uninstalls the legacy `.exe` install of Claude Desktop on Windows, which provisioning the `.msix` package leaves behind in a Claude Desktop on third-party (3P) rollout. Do this as each affected user, not from the system account or an elevated session. Quit Claude Desktop first, then run this in a Command Prompt:

```cmd
"%LOCALAPPDATA%\AnthropicClaude\Update.exe" --uninstall -s
```

When the command finishes, delete the `%LOCALAPPDATA%\AnthropicClaude` folder and the Start menu shortcut `%APPDATA%\Microsoft\Windows\Start Menu\Programs\Claude.lnk`.